**Calling Claude from Apple's model framework**

Apple developers who want to bring Claude into their more complex workflows can do so without leaving Apple's own framework for using models in Swift. Anthropic made this possible with a new Swift package, which it announced on June 8, 2026, stating that availability would come one day later. Anthropic called the release Foundation Models framework support for Claude, since the package connects Claude to Apple's Foundation Models framework.